On demo morning, a product manager at a real estate startup opens the team's new app inside Zoom and sees an empty panel. No error message appears anywhere.

That symptom points to the domain allowlist, the list of approved domains kept for each app in Zoom Marketplace. According to the zoom-apps-sdk skill in the partner-built Zoom plugin for Claude, a Zoom App's URL must be on that list, or Zoom shows a blank panel with no error.

To fix it, someone on the team goes to https://marketplace.zoom.us/, opens the app and its **Feature** tab, finds **Add Allow List** under **Zoom App**, and adds the app's domain, for example `yourdomain.com` for production or `xxxxx.ngrok.io` for development. They should also add `appssdk.zoom.us` and any CDN domains that the app uses.